**Troubleshooting: a C# weather tool fails and the logs are empty**

*What happens.* A program using the beta tool runner in Anthropic's C# SDK asks Claude for the weather. The HTTP call inside the tool throws, Claude receives an error result containing the exception's message, and the application records nothing.

*Why.* The runner catches a tool's exception and returns it to Claude with `is_error: true`. The C# SDK does not log a failed tool, and its runner exposes no hook for viewing the result before it is sent. The code that starts the run only supplies request parameters, passes the tools as a separate second argument, and awaits completion:

```csharp
var runner = client.Beta.Messages.ToolRunner(
    new MessageCreateParams
    {
        Model = Model.ClaudeOpus5_6,
        MaxTokens = 1024,
        Messages = [new BetaUserMessageParam { Content = "What's the weather in San Francisco?" }],
    },
    [getWeatherTool]
);

Console.WriteLine(await runner.RunUntilDoneAsync());
```

*Where to fix it.* Open the definition of `getWeatherTool`, a `BetaRunnableTool`. Its `Name` and its `Definition` (a `BetaTool` holding `Name`, `Description`, and an `InputSchema` with `Properties` and `Required`) can stay as they are. Change the third member, the `Run` delegate, which reads its arguments from `toolUse.Input`. `CallExternalWeatherService` is application code.

```csharp
Run = async (toolUse, cancellationToken) =>
{
    try
    {
        return await CallExternalWeatherService(
            toolUse.Input["location"].GetString()!,
            cancellationToken
        );
    }
    catch (HttpRequestException ex)
    {
        Console.Error.WriteLine(ex);
        throw new BetaToolError($"Weather service unavailable: {ex.Message}");
    }
},
```

*Result.* The `catch` block writes the exception to the error stream before Claude sees anything. Throwing `BetaToolError` then sets the content of the error: the runner sends a `tool_result` with `is_error: true` whose text begins "Weather service unavailable:".